**Picking among several connected browsers in Claude Code**

When more than one browser is connected and a browser action runs, a Claude in Chrome user can choose in-chat which one to use. This choice arrived with Claude Code version 2.1.154. The same selection can also be made through a slash command and its menu entry, written in the changelog as `/chrome` → "Select browser…".